**Does a value set through the Claude Tag API stick by itself?**

*My understanding is that once our pipeline turns Claude off in a channel, that setting is locked against edits in the UI. Correct?*

Not by default. Whether it holds depends on Claude Tag read-only mode, an organization setting that limits manual changes. Say your pipeline (scripts or Terraform calling the Claude Tag API, a beta for Claude Enterprise organizations) turns Claude off in a channel, and someone then tries to turn Claude on in claude.ai:

- **Read-only mode off:** the person's change goes through, and it stands until your pipeline sets the value again.
- **Read-only mode on:** claude.ai refuses the person's change.

To have claude.ai block that manual edit, ask an organization owner to turn the mode on.